# Reference card: "where" questions on Claude Platform

Several Claude Platform questions come down to a location. This card gives the answer for each.

| Question | Answer |
| :--- | :--- |
| Where does model inference run? | Inference geo controls it. |
| Where is data stored at rest? | Workspace geo controls it. |
| Where can a given feature be used? | The feature's own page says. |
| Where does the MCP client run? | With the MCP connector you run none. With client-side MCP helpers you run your own. |
| Where does administration happen? | In the Admin API, the Usage and Cost Analytics API and the Compliance API. |

**Data residency** is the name for the first two rows together. They are two controls with two subjects: one concerns computation and the other concerns storage.

**Feature availability.** Platform features work across the Claude Platform APIs, yet availability should be confirmed feature by feature. Eligibility under zero data retention (ZDR) and HIPAA readiness is listed the same way, one feature at a time.

**MCP servers** provide tools that Claude can call. The MCP connector links Claude to remote MCP servers so it can call their tools while you operate no MCP client. Client-side MCP helpers serve the opposite arrangement. They are SDK helpers that convert between MCP types and Claude API types when the client is yours, for example for local servers, prompts or resources.

**Servers in a private network** are the case for MCP tunnels. A tunnel connects Claude to an MCP server inside your network over an outbound-only connection, with no inbound ports open.

**Administration and governance** of an organization's use of the platform belong to the three APIs in the last row.